The `Claude’s connectors` tab, under `Claude’s access` on the Claude Tag page, lists Claude Tag's connections (its own sign-ins) and is where a tool's API key is added after launch. Claude Tag is Claude in Slack on Team and Enterprise plans. Three steps come first:

1. Create an email address for Claude Tag.
2. Invite it to each tool like a new hire, scoped to only what it needs.
3. Create an API key as Claude Tag in each tool.

Complete one tool end to end before starting another. A service's first key is on in every channel once saved.